Re-searching on confirm data is a pitfall at the very end of an eval-driven Claude cost-reduction search. It happens when the joint confirm, the check whose gates decide whether a configuration ships, comes back as a failure and the team uses those same results to hunt for another candidate. The procedure rules this out. A failed confirm calls for an honest report naming the best configuration that passed its gates, with no new search built on the confirm's data.